**Same Claude Opus 5.5, 62% less cost, fewer passes**

On 134 repository coding tasks tested October 21 to 23, 2026, Claude Opus 5.5 passed 72.1% of attempts at $4.78 USD each with `medium`, its default, and 63.0% at $1.84 USD each with `low`. The model stayed the same; the saving came with a loss of intelligence. `medium` and `low` are levels of effort, the Claude Platform control that trades intelligence for cost and also for latency inside one model.